**The `self` entry is a dict and my worker's ID is a string. Do I need to wrap the ID in an object, or keep two separate lists?**

Neither. In a Claude Managed Agents (beta) `multiagent_20261001` block, `subagents.predefined_agents` is the roster of agents the coordinator can delegate to, and it accepts both forms together. Plain agent ID strings sit in the same list as `{"type": "self"}`, the entry that lets the coordinator hand tasks to copies of itself. With the Python SDK, where `worker` came back from `client.beta.agents.create`:

```python
"subagents": {"type": "enabled",
              "predefined_agents": [worker.id, {"type": "self"}],
              "inline_agents": {"type": "disabled"}},
```

An ID in the roster is a reference to that agent. When spawned, it runs in its own thread on its own `model`, `system` and `tools`.